Free access to every feature and publicly readable code are two things a lab may check before adding a scientific tool library to Claude. Both hold for ToolUniverse: anyone can find its source code on GitHub, and all of its features are free because the project is open source. The license that provides this is the Apache License 2.0. Claude connects to the library through the ToolUniverse desktop extension in the Claude Desktop App.